**We haven't hooked Claude Tag up to a data warehouse, so I assume charts are off the table for us. Right?**

Not entirely. Running warehouse queries depends on that connection, but Claude Tag can chart numbers that people have posted in the channel even without one. A triage channel is a good example: Claude can turn the request volume there into a chart. What it works from in this setup is what your team has put in the channel, so ask about numbers that appear there.